# How to set up a weekly research report with Claude

This procedure comes from the Claude Academy course AI Fluency for Scientists (beta). It follows one recipe for building an agent, meaning an AI that works toward a goal on its own: do the job with Claude once, save that work as a skill, then put the skill on a schedule. Stay in one chat throughout.

**1. Produce the report once.** Ask:

> What are the most interesting things that have come out in the past week related to my line of work? Include news, new papers and preprints. Give me a link and a date for each one.

**2. Correct and widen it.** Respond with feedback such as "I already knew about these" or "this one is outside my area." Next, ask what else you might not think to look up but should keep tabs on, and have Claude pull that in.

**3. Ask for one idea** for something you might do differently in your work, then say what would make it more helpful.

**4. Save the work as a skill**, which lets you trigger the report at any time:

> I would love to get a report like this every week. Set up a skill so that when I say "give me my weekly news report," you do all of this again, with my feedback built in.

If Claude can't save skills for you, request a step-by-step guide.

**5. Schedule it.** Tell Claude to run it every Monday at 9 a.m. Ask for its top three recommendations on how you should receive the briefings and what, if true, would make each the best. Then have it build the agent, and talk it through until setup is complete. If your plan can't schedule work, trigger the skill yourself each Monday.